**What states can Anthropic's enforcement status on a user profile take? I'm writing a switch statement.**

The beta User Profiles API in the Claude API, which registers the end customers a platform serves, defines `BetaUserProfileEnforcementStatus` as Anthropic's enforcement status of a profile. It takes one of four values: `unrestricted`, `pending`, `restricted` or `banned`. Anthropic may add more values, so your switch needs a default branch, and that branch should read any unrecognized value as `restricted`. A small normalizing function keeps this rule in one place:

```python
KNOWN = {"unrestricted", "pending", "restricted", "banned"}

def enforcement_status(value):
    return value if value in KNOWN else "restricted"
```